The Make plugin for Claude provides ten tools for Make scenarios, more than for any other object type in its Claude marketplace listing. Their names cover listing, getting, creating, updating, deleting, activating, deactivating and running scenarios, plus two tools for a scenario's interface:

```
scenarios_list
scenarios_get
scenarios_create
scenarios_update
scenarios_delete
scenarios_activate
scenarios_deactivate
scenarios_run
scenarios_interface
scenarios_set_interface
```